**Sample loop for keeping a side copy of runner messages**

*Anyone have the correct loop for tracking history alongside the streaming Python tool runner (Claude API)? I need it for restarts.*

For `client.beta.messages.tool_runner(...)` with `stream=True` (beta), handle each yielded stream in a fixed sequence. Get the final message, append it as the assistant turn, and then look at `stop_reason`. Only `tool_use` and `pause_turn` mean the turn continues.

```python
for stream in runner:
    message = stream.get_final_message()
    history.append({"role": "assistant", "content": message.content})
    if message.stop_reason not in ("tool_use", "pause_turn"):
        break
    tool_turn = runner.generate_tool_call_response()
    if tool_turn is not None:
        history.append(tool_turn)
```

`generate_tool_call_response()` executes the tools and returns the matching `tool_result` user turn, which is why it comes after the check. A paused turn has no tool result, so the `None` test keeps an empty entry out of your history.